**Advisor tool (Claude API, beta): what it does**

The advisor tool on the Claude API, currently in beta, puts two models to work on one task. The executor model is the faster, lower-cost model that does the work. The advisor model is a higher-intelligence model that the executor can consult in the middle of its generation. When consulted, the advisor reads the conversation and produces strategic guidance, either a plan or a course correction. The executor then picks the task back up and carries on with that guidance in hand.